A three-person game studio has three wishes for Claude Code: it should know their engine's build commands, keep answers brief, and never skip formatting after an edit. Ravi, the lead, assumes he must pick one customization feature and squeeze everything into it.

He doesn't have to, because Claude Code's customization features combine. Each wish has its own home:

- **What Claude should know** goes in CLAUDE.md, which holds project conventions, commands, and structure and stays loaded under any style.
- **How Claude responds** goes in an output style, a set of instructions for role, tone, and format across a session.
- **What has to be guaranteed** goes in a hook, which Claude Code runs itself at a lifecycle event.

For brevity, Ravi selects the built-in Concise style in `.claude/settings.local.json`, matching the name's letter case:

```json
{
  "outputStyle": "Concise"
}
```